After a change of model, a Claude API request with a fixed thinking budget may start returning a 400 error. The cause can be that the new model rejects thinking type `"enabled"`, the deprecated extended thinking setting. Models that take it are Claude Mythos Preview, Claude Opus 4.6, Claude Sonnet 4.6, Claude Opus 4.5, and Claude Haiku 4.5. Four more have extended thinking and nothing else where a platform still serves them: Claude Sonnet 4.5, Claude Opus 4.1, Claude Opus 4, and Claude Sonnet 4. Other models in the platform's thinking-types table reject it.